**Briefing: safeguards to review before adopting pr-review-crew**

*Subject.* pr-review-crew is a quickstart in anthropics/claude-quickstarts in which a crew of Claude agents reviews pull requests and proposes fixes for bugs it has proven with failing tests.

*The API key.* In CI the key is stored as the secret `ANTHROPIC_API_KEY`. According to the quickstart's README, a person who can push a branch can also edit the workflow in their own pull request. It therefore says to hold the key in an environment with required reviewers, or else to use a key with a low spend limit.

*Command isolation.* The code to inspect is `sandbox.py`, home of the jail that every command runs in, the hook applied to every tool call, and each step's limits. Agent commands and the crew's tests go inside `bubblewrap`, with no network and no key. Commands can still read files that your user can read.

*Verification.* `checks.py` covers what the crew's own code runs. That means each proof, each fix, and then all the fixes together.

*Managed Agents.* Setting `CREW_RUNTIME=managed` puts the model loop on Claude Managed Agents and keeps the same crew. Because this is an adapter (`managed.py` and `managed_tools.py`), the tools all still execute in your own job, and the default runtime's setup is still required.

*Rollout.* The README recommends observe mode first, with every comment read before the crew's fixes are turned on. Repository requirements for CI are in `ci/README.md`.